Three teams at a newspaper wrote tool servers in three languages, and the Ruby developer building the newsroom assistant does not want a separate launcher for each. The Ruby client in the Model Context Protocol (MCP) tutorial "Build an MCP client" (docs version 2026-07-28) supports Ruby, Python and Node.js servers from one method. `File.extname` reads the script's extension to choose the command, and any extension other than `.rb`, `.py` or `.js` raises an `ArgumentError`. `MCP::Client::Stdio`, from the `mcp` gem, provides the stdio transport. The method then initializes the MCP client and lists the available tools.

```ruby
command = case File.extname(server_script_path)
when ".rb"
  "ruby"
when ".py"
  "python3"
when ".js"
  "node"
else
  raise ArgumentError, "Server script must be a .rb, .py, or .js file."
end

@transport = MCP::Client::Stdio.new(command: command, args: [server_script_path])
@mcp_client = MCP::Client.new(transport: @transport)
@mcp_client.connect

tool_names = @mcp_client.tools.map(&:name)
```